A variance threshold of 15% printed as "default threshold, not plant-set" shows that the figure did not come from the plant itself. It appears when machining data is absent from the Plant context, a condition that also leaves no plant setup or tool-change values and no cell map to work with. The default and its wording are specified by the quote-build skill in Anthropic's Claude for Manufacturing plugin.